Having spent years on Google Cloud, the developer of a used-bookstore catalog assumes one rule covers everything: whatever permissions let in, removing them shuts down. Her agent rewrites book descriptions, sometimes on demand and sometimes on a weekly schedule.

Half of that assumption holds. For Claude Managed Agents (beta) on Claude Models on Google Cloud (Anthropic managed), Google Cloud IAM is what controls access. Taking that access away, however, does not stop a session that is already running, and it does not stop a scheduled deployment.

So she plans stopping as a separate procedure. A running session gets a `user.interrupt` event sent by itself. The weekly deployment gets paused, which blocks new scheduled runs while still allowing manual ones, or archived, which ends the schedule permanently. Once the session is `idle`, she can archive it to keep its history.